A student building a staff directory tool already lets callers choose between readable and machine-friendly output, but he has not yet written the code that produces each. In the Node/TypeScript guide of Anthropic's mcp-builder skill (anthropics/skills, v1 of the MCP TypeScript SDK), the sample handler branches on `params.response_format`:

```typescript
let textContent: string;
if (params.response_format === ResponseFormat.MARKDOWN) {
  const lines = [`# User Search Results: '${params.query}'`, "",
    `Found ${total} users (showing ${users.length})`, ""];
  for (const user of users) {
    lines.push(`## ${user.name} (${user.id})`);
    lines.push(`- **Email**: ${user.email}`);
    if (user.team) lines.push(`- **Team**: ${user.team}`);
    lines.push("");
  }
  textContent = lines.join("\n");
} else {
  textContent = JSON.stringify(output, null, 2);
}
```

For Markdown it builds a heading, a count of results found and shown, and a section per user with the name and the ID in parentheses. For JSON it serializes the structured `output` object with `JSON.stringify(output, null, 2)`.